Yuki chats with Claude Code in Japanese on personal projects and in English at work. She notices that her session titles follow whichever language she used, and her list of sessions has become a mix. She would prefer every title in one language.

The mixed titles come from a change in Claude Code 2.1.176 (June 12, 2026): from that release, session titles were generated in the language of the conversation. A conversation in Japanese gets a Japanese title, and one in English gets an English title.

To make titles consistent, Yuki sets the `language` setting, which pins a specific language. Someone who likes titles that match each conversation can leave `language` unset and keep the conversation-based behavior.